**How do I make Claude Code run my script before each shell command?**

*I have a script called `filter-test-output.sh` that trims test output. How do I wire it up?*

Register it in your settings.json as a `PreToolUse` hook with the matcher `Bash`, which runs it before every Bash tool call:

```json
{
  "hooks": {
    "PreToolUse": [
      {
        "matcher": "Bash",
        "hooks": [
          {
            "type": "command",
            "command": "~/.claude/hooks/filter-test-output.sh"
          }
        ]
      }
    ]
  }
}
```

Next, create the folder, save the script there as `~/.claude/hooks/filter-test-output.sh`, and make it executable:

```bash
mkdir -p ~/.claude/hooks
chmod +x ~/.claude/hooks/filter-test-output.sh
```

Run the `chmod +x` line after the file has been saved. If your script parses the hook input with `jq`, as the standard test-trimming example does, `jq` has to be installed on the machine.